**Cleanup in the Zoom Electron Meeting SDK lifecycle**

Cleanup is the final action in the Electron Meeting SDK lifecycle recommended by the Zoom plugin for Claude, coming right after `leaveMeeting`. It belongs to step seven, in which the app leaves the meeting and releases SDK resources cleanly. The plugin's guidance gives its purpose in one line: "Cleanup prevents stale state and callback leaks on app relaunch."